**Worked example: a trial with no posted results in asset-comps**

Suppose that during the Research phase of the asset-comps skill, from Anthropic's anthropics/life-sciences repository, Claude needs efficacy numbers for a Level 2 competitor. Levels 1 and 2 are the skill's threat levels for marketed and late-stage products. The trial's ClinicalTrials.gov record shows design and endpoints but no results.

Writing TBD or Unknown is ruled out, because the skill forbids placeholder text for Level 1–2 efficacy and safety. Writing "Not publicly available" is also premature. The anti-fabrication protocol and Absence_Claims in `00-research-standards.md` require checking the canonical source and running at least one search aimed at disproving the absence.

The skill warns that ClinicalTrials.gov often has no results posted even when a paper or abstract exists, so PubMed, conference abstracts and sponsor press releases must be searched too. Its source list shows where to look. PubMed holds published efficacy and safety data, and web search covers conference data, recent news and gap filling. For an approved drug, FDA documents give the label and safety information, reached by a web search on accessdata.fda.gov followed by a fetch. ChEMBL covers drug details, mechanism and target, a trial registry covers design, endpoints and results, and licensed pipeline and competitor data is used where the user has it.

If an abstract turns up, its numbers go into the research file. If the searches find nothing, "Not publicly available" may be written, and the item then counts as researched instead of as a gap.

Either result is later consolidated into `waypoints/findings.json` (schema in `waypoint-schemas.md`), with every quote, source and anomaly carried across and listed PDFs handled under Download_Safety. Should Level 1 or 2 coverage remain short while budget remains, targeted searches follow, and then a checkpoint with the user precedes Phase 3.